**If the highest-accuracy configuration fails least often, wouldn't it also be the cheapest per solved coding task?**

In Anthropic's internal benchmark of 134 coding tasks on Claude Managed Agents, it was the most expensive. Cost per passed attempt was $6.63 USD for Claude Opus 5.5 alone at `medium` effort, the setup with the best pass rate (72.1%). Adding Claude Haiku 5.5 subagents brought that to $4.86 USD with no added prompt and $4.81 USD with a delegation prompt for the orchestrator. Claude Opus 5.5 alone at `low` effort was cheapest at $2.92 USD per passed attempt, though it passed only 63.0% of attempts. All figures are list-price token costs with 5-minute prompt caching and exclude session runtime.